Your privacy policy and terms must appear before the new account exists, and that ordering is something to verify when you test signing up with Claude from your connector, a Claude Platform beta. Watch the page order too: approval on Claude's side comes first, any sign-up steps of yours follow, and your permission screen is last. After you allow access there, Claude should show the connector as connected. Those results mark a passing test server check, after which you remove the custom connector from Claude.